The first 2026 release of the Anthropic C# SDK's Foundry package came on 2026-01-06 and listed a single feature, an addition to the client. That release was version 0.3.0 of `Anthropic.Foundry`. A C# developer tracing what changed between 0.2.0 and 0.3.0 will find that the new client feature was `EnvironmentUrl`.